Files that Claude saves to a Claude Code session's scratchpad land inside Claude Code's temp directory, and that directory's location depends on the operating system. On Windows it is `%TEMP%\claude\`. A Mac uses `/private/tmp/claude-<uid>/`. Linux uses `/tmp/claude-<uid>/` unless `$TMPDIR` is set, in which case the path becomes `$TMPDIR/claude-<uid>/`. To relocate the temp directory, set the `CLAUDE_CODE_TMPDIR` environment variable.